**Whether to edit a mod's hook after a failed value copy**

Not every `call refused` or `result withheld` line in Claude Code means that a mod's checking hook, such as a `tool.call` hook, needs editing. The detail in the line decides it. When the values that the hook returns or passes on are nested too deeply, flatten them; the line for that case includes `is not plain data: nesting deeper than 28000 levels`. When the hook didn't run at all, its code should stay untouched, and the line shows this with `could not be given its argument`.